A tabletop war game companion app added recovery from refused requests on Claude Fable 5.2. Then a partner asked to host the Java backend on a provider with no server-side support for it, and the developer began sketching a retry loop.

Refusal fallbacks come in two forms in the Claude Java SDK, and the second covers this case.

The server-side form is the `fallbacks` parameter on the beta messages call. It is set on the beta `MessageCreateParams.builder()` with `.fallbacksDefault()` and `.addBeta(AnthropicBeta.SERVER_SIDE_FALLBACK_2026_07_01)`, which sends the beta header `server-side-fallback-2026-07-01`.

The client-side form is `BetaRefusalFallbackInterceptor`, intended for providers without server-side support. A working demonstration is in the Java SDK repo at `anthropic-java-example/src/main/java/com/anthropic/example/FallbacksExample.java`.

The app can keep the parameter where the provider supports it and use the interceptor for the partner's deployment. Fallbacks are opt-in, and a refused request with none configured simply stops.